While wiring Claude into a video-transcoding service, an engineer starts writing a description of the inputs for shell access. She wants a field for the command plus a custom field for a time limit, so long encodes get cut off.

With the Claude API bash tool, which lets Claude request shell commands for an application to run, that description is not written at all. The tool is schema-less: the developer supplies no `input_schema`, because the schema is built into Claude's model and cannot be modified. The definition needs only its two required fields:

```json
{"type": "bash_20250124", "name": "bash"}
```

The input fields that Claude sets are `command` and `restart`, and her custom field cannot be added to them. The time limit belongs in her application, which owns the shell process and its timeout.